Efficiency-first is a four-step method for finding the Claude model that suits an application:

1. Begin the implementation with a faster, more cost-effective model such as Claude Haiku 5.5.
2. Test the use case thoroughly.
3. Evaluate whether performance meets the requirements.
4. Upgrade only if a specific capability gap makes it necessary.

The last step is conditional. When Claude Haiku 5.5 meets the requirements in testing, the method calls for no upgrade.